**An empty string in the skill list (Claude Agent SDK)**

An empty string among the Agent Skill names in the `skills` option makes `query()` reject the list before the Claude Code process starts. The Claude Agent SDK has checked for this since Python version 0.2.129 and TypeScript version 0.3.221. Both languages use nearly the same wording and differ only in the closing punctuation. Python reports `Skill names must be non-empty strings`, and TypeScript reports `Skill names must be non-empty strings.`

```python
from claude_agent_sdk import ClaudeAgentOptions

# Python: the second entry is empty, so query() rejects the list
options = ClaudeAgentOptions(skills=["pdf", ""])
```